Server-managed settings are a kind of managed policy that the Claude Agent SDK fetches regardless of `settingSources` (`setting_sources` in Python). The fetch happens on an eligible configuration when the session authenticates with a qualifying credential, such as an organization OAuth login, a directly configured API key, or a `user_oauth` Anthropic profile. An Owner in your Claude organization controls these settings, and you can't disable them from the SDK.